**Q: I'm new to Bedrock and use InvokeModel. I read that changing Claude's effort mid-conversation needs a beta header. Where does that header go?**

With the Amazon Bedrock InvokeModel API (`bedrock-runtime`), it isn't a header at all. To enable per-message effort, the beta feature that sets a new effort level through a `role: "system"` message, put the beta value in the `anthropic_beta` array of the request body. This JSON fragment shows that field alone:

```json
{
  "anthropic_beta": ["mid-conversation-output-config-2026-07-01"]
}
```

The effort change itself is an entry in `messages`:

```json
{"role": "system", "content": [], "output_config": {"effort": "low"}}
```

On `bedrock-runtime`, the supported models are Claude Fable 5.2, Claude Mythos 5.2, Claude Fable 5.1, Claude Opus 5.6, Claude Opus 5.5 and Claude Sonnet 5.6.